**Checking the active `ant` profile before an EFS test**

*Signed in with the CLI. How do I make sure test messages hit my EFS workspace?*

With CLI sign-in on Claude Platform, the workspace comes from the CLI profile you use. Sign in under a profile for the Enterprise Frontier Safeguards (EFS) workspace, make that profile the active one, and then verify the result:

```bash
ant profile activate <profile>
ant auth status
```

Replace `<profile>` with the name of the profile you signed in under. Run the `ant auth status` check before you send anything, because a Messages API request follows the workspace its credential acts on, and one sent through another workspace can succeed without EFS.